Checking how relevant Google Ads Search ads are, sketching responsive search ad concepts, and finding friction that occurs after the click are grouped together under one skill that spans ad creative and landing pages. Automations.app includes it in the Google Ads Optimizer plugin on the Claude marketplace under the name `google-ads-creative-landing-pages`.